**How do I get from a PDF page to an image object in Python so that I can show it to Claude?**

The `pdf_to_base64_pngs` function in the Claude Cookbook recipe "Using Haiku as a sub-agent" does it with PyMuPDF, imported as `fitz`, and PIL. It opens the file with `fitz.open`, loads each page by number with `doc.load_page`, and renders the page with `page.get_pixmap` into a pixmap, the rendered pixel data. `Image.frombytes` then builds an RGB PIL image from the pixmap's width, height and samples.

```python
import fitz
from PIL import Image

doc = fitz.open(pdf_path)
for page_num in range(doc.page_count):
    page = doc.load_page(page_num)
    pix = page.get_pixmap(matrix=fitz.Matrix(300 / 72, 300 / 72))
    image = Image.frombytes("RGB", [pix.width, pix.height], pix.samples)
doc.close()
```

The recipe goes on to encode these images for Claude Haiku 5.5.